Tomasz built a small dashboard showing who can use each Claude project at his logistics company. It reads `user_id` from every record, and it crashes whenever a record has no such field.

The cause is how the Claude Compliance API's List project collaborators endpoint (`GET /v1/compliance/apps/projects/{project_id}/collaborators`) shapes its results. The `data` array holds principals, meaning the parties that were granted access, as a discriminated union: each entry has a `type` field that determines what kind of object it is. There are four values:

- `"user"`: an individual user
- `"group"`: an RBAC (role-based access control) group
- `"organization"`: the whole organization
- `"organization_role"`: all holders of a specific organization-level role

Tomasz's parser should check `type` first and branch on it. Only `"user"` entries carry `user_id`, while the other three carry `group_id`, `organization_uuid` and `organization_role` respectively.